**`edgartools-sec-data`: skill naming in the Research Desk workshop**

`edgartools-sec-data` is the `name` in the frontmatter of the SKILL.md file used by Anthropic's Research Desk workshop for Claude Managed Agents. The skill is the desk's manual for pulling SEC data. If provisioning fails at the skill step, the troubleshooting table lists the requirements to check: the upload folder name must match that `name`, and the frontmatter needs a lowercase hyphenated `name` plus a non-empty `description`. The workshop's upload command shows the matching folder:

```bash
-F "files[]=@skills/edgartools/SKILL.md;filename=edgartools-sec-data/SKILL.md"
```